# Spot the errors: a routing proposal for a reseller customer

A platform on Claude Platform has two workspaces, one with Enterprise Frontier Safeguards (EFS) on and one without. Its customer Northwind is eligible for EFS, uses Claude internally, and also serves Claude to clients of its own. Find the four errors in this proposal.

> 1. Northwind is eligible, so EFS covers Northwind and its clients.
> 2. One user profile is enough for all Northwind traffic.
> 3. Client requests can share the EFS workspace.
> 4. Access Transparency is on for our whole organization, which has no effect on this plan.

## Answers

**1.** The onboarding steps can give EFS to Northwind's internal use and nothing more. Northwind has to tell the platform which requests are internal. Whether its clients can get EFS is a question for the platform's Anthropic account team.

**2.** Two profiles are required, with a record of which is which. The first is set up by the onboarding steps for internal use only and goes with a workspace that has EFS on. The second carries client requests through the workspace without EFS, and the clients are treated together as one customer without EFS.

**3.** EFS applies to every request in that workspace, and the platform's bucket holds the safety data from it. Traffic from a customer without EFS must never go there.

**4.** The profile of a customer without EFS is unmarked and isn't approved. When Access Transparency is on for the workspace without EFS or for the whole organization, Anthropic can refuse requests that carry such a profile. The platform asks its account team how to serve these customers before it sends any of those requests.